An instructional coach works with two science teachers. One prints everything from Word, and the other prefers designed pages. The coach asks whether both get the same lesson, and who decides how big the writing spaces are.

In the `k12-lesson-plan-creation` skill from Anthropic's anthropics/k12-teacher-skills repository, both versions start from `lesson.json`, the file that lists the lesson's content as blocks. On the Word path, the renderer turns that file into documents block by block and does some work by itself, such as sizing answer boxes and drawing ruled lines. Otherwise, Claude Docs and Design pages are made from the same file. On that canvas, the skill tells Claude to render each block however serves the page, and the jobs the Word renderer does automatically become Claude's own: it sizes the answer boxes and draws the ruled lines itself.